**Coming from web search here. Do I have to opt out of citations on web fetch if I don't want them?**

No opt-out is needed, because the two Claude tools have different defaults. Web search keeps citations on at all times. The web fetch tool starts with them disabled and produces them only when its definition in a Messages API request contains `"citations": {"enabled": true}`. Leave the field out and the answer carries no citations. If you later want Claude to be able to cite particular passages of the documents it fetched, define the tool like this:

```json
{
  "type": "web_fetch_20250910",
  "name": "web_fetch",
  "citations": { "enabled": true }
}
```

This parameter belongs to the Messages API. On Claude Managed Agents, web fetch is part of the agent toolset and comes without `citations`.